**Honestly, maintaining host lists sounds tedious. Can't I just open up the network on all my Managed Agents sandboxes and move on?**

The API permits it, but it's the wrong default. For a Claude Managed Agents (beta) cloud environment, use `limited` networking unless the agent must reach sites you cannot list in advance. `limited` restricts the sandbox to the hosts in `allowed_hosts`, plus whatever `allow_package_managers` and `allow_mcp_servers` add. The alternative, `unrestricted`, gives full outbound access apart from a general safety blocklist, and it carries risks you should review before using it.

Under `limited`, three habits matter: keep an explicit `allowed_hosts` list, grant only the minimum network access the agent requires (the principle of least privilege), and audit the allowed hosts regularly.